**Python SDK: attach a memory store to a Managed Agents session, look-but-don't-touch, with a hint for the agent. Snippet?**

```python
session = client.beta.sessions.create(
    agent=agent.id,
    environment_id=environment.id,
    resources=[
        {
            "type": "memory_store",
            "memory_store_id": store.id,
            "access": "read_only",
            "instructions": "Product catalog notes. Consult before answering pricing questions.",
        }
    ],
)
```

Here `store` is an existing Claude Managed Agents memory store, a persistent collection of text documents that is in public beta. Change `access` to `"read_write"`, or drop it since that is the default, if the agent should be able to modify the files. The `instructions` field is optional and can be left out.

Attaching is a session call, so it uses the `managed-agents-2026-04-01` beta header. The `agent-memory-2026-07-22` header belongs to the `client.beta.memory_stores.*` calls, where the SDK sets it automatically.